The per-design CSV of Anthropic's binder-gauntlet skill accompanies the markdown dossier and has one row per binder design. Its first column holds the binder sequence, so rows can be joined to whatever table lists the designs. After that comes one column per reported quantity, with self-explanatory names and units in the header. Example column names include:

```
af2ig_ipae_mean, boltz_dockq_to_design_min, monomer_plddt, consensus_pass, homodimer_iptm, net_charge_pH7.4
```

Controls are added as extra rows, and a `role` column marks each row as `design`, `positive_control`, `scramble` or `decoy`.